**I ran `claude --debug` and the `[spellcheck]` lines in Claude Code's log mention a missing dictionary. I'm new to this. What do I do?**

That error means your spell checker (aspell, hunspell, or ispell) can't find the dictionary it needs. If you set `language` in Claude Code's `spellcheck` setting, the checker has no dictionary for that value. If you left `language` unset, the checker has no default dictionary. You can fix it either by installing the dictionary or by changing `language` to one you already have. For example, if hunspell's `en_GB` dictionary is installed:

```json
{
  "spellcheck": {
    "enabled": true,
    "checker": "hunspell",
    "language": "en_GB"
  }
}
```